Supermetrics is a European software startup that builds marketing data infrastructure for more than 200,000 businesses. It offers a Claude connector, an integration that links Claude to a marketer's ad and analytics platforms. Through it, a marketer can ask Claude why a campaign underperformed and receive an answer pulled live from those platforms. If the marketer approves, Claude can then pause or adjust the campaign without leaving the conversation. Anthropic describes the product in its Supermetrics customer case study.